**One more action, and all of them vanish**

Noor generates one action per toolbar command for her diagram editor, an MCP App that renders in Claude. After she adds the sixty-fifth, Claude can no longer use any of them, including the ones that worked yesterday.

These actions are app tools, registered in a view (one rendered instance of the UI). Three limits affect the whole view:

- At most 64 tools in one view.
- At most 1 MiB as JSON for all of the view's tool definitions together.
- `type: "object"` at the root of every tool's `inputSchema`.

Breaking any one of them means Claude can't use any of the view's tools. Noor cuts the list back to 64 or fewer, then checks the combined JSON size and each schema's root type. App tools aren't available in every organization or conversation.